**Zoom Cobrowse SDK error 9999 is the bad-token error, correct?**

It isn't. In the zoom-cobrowse-sdk skill, which ships with the partner-built Zoom plugin in the anthropics/knowledge-work-plugins GitHub repository, the token error is 2001, named `TOKEN_INVALID`, and it is the only code listed under auth errors. Error 9999 is named `UNDEFINED` and is the only code listed under service errors. The skill links both 2001 and 9999 to their entries in `troubleshooting/error-codes.md`. For questions about how tokens are generated and structured, the skill has a separate JWT authentication guide at `concepts/jwt-authentication.md`.